**Can I run a Bundle's whole lifecycle by API, create through delete, and see the changes afterward?**

Only the middle of it. The Bundle endpoints of the Claude Tag API (beta, Claude Enterprise organizations only) list, get, update, attach and detach Bundles, the named sets of access that Claude uses in Slack. In Python, under `client.beta.organization.claude_tag.bundles`:

| Action | Method |
|---|---|
| List | `list()` |
| Get | `retrieve()` |
| Update | `update()` |
| Attach | `targets.create()` |
| Detach | `targets.delete()` |

Organization owners and Claude Tag admins create Bundles in claude.ai and can delete them only there. For visibility, Bundle changes record Claude Tag Activity Feed events. Reading requires the `read:claude_tag` scope, and making changes requires `write:claude_tag`.